An administrator who wants a Claude Console organization to pay for an app's Claude usage needs linked billing. A person who only wants to prove their identity to an app, with no money or plan involved, is using something different. In that second case their Claude plan doesn't carry into the app, the app can't run Claude for them or charge them via Claude, and any fees come on the app's own bill. This identity-only option is signing in to other apps with Claude, currently in beta.